The `capacity-plan` skill of Anthropic's Operations plugin supplies a Markdown output template. Its header names the team or project, the period and the team size:

```markdown
## Capacity Plan: [Team/Project]
**Period:** [Date range] | **Team Size:** [X]
```

Six sections follow in order: Current Utilization, Capacity Summary, Upcoming Demand, Bottlenecks, Recommendations and Scenarios.